# How Claude Code loads and maintains the auto memory index

Auto memory is the set of notes that Claude writes for itself in Claude Code so that knowledge survives from one session to the next. It is on by default in local sessions, where the notes live in `~/.claude/projects/<project>/memory/`. That directory holds an index named `MEMORY.md` and one topic file per memory.

Only a bounded part of the index enters a new session. While auto memory is on, Claude Code loads the first 200 lines of `MEMORY.md` or its first 25KB, stopping at whichever boundary arrives first. To keep the index short, Claude moves detailed notes out into separate topic files.

The limits are checked on writes as well. Each time Claude writes to `MEMORY.md`, Claude Code compares the file with the 200-line and 25KB read limits. An oversized index is not rejected: the write goes through, and Claude Code then returns an error that tells Claude to rewrite the index.

These two numbers belong to `MEMORY.md` alone. CLAUDE.md files, the instructions that you write yourself, follow different rules. Claude Code skips a CLAUDE.md file over 4 MiB, and both path-scoped rules and CLAUDE.md files in subdirectories have their own, smaller per-file limit.

Two signals make the system observable. A message such as "Saved 2 memories" or "Recalled 2 memories" means that Claude is updating or reading its auto memory. And when Claude writes a memory file that begins with YAML frontmatter, Claude Code stores the write time in a `modified` field as an ISO 8601 timestamp, so that you, and Claude on a later read, can judge how current the fact is.